**My TypeScript request handler calls `client.beta.agents.create` and then starts a session for every incoming request. I assumed agents in Claude Managed Agents were throwaway objects. Is that right?**

They aren't throwaway. An agent in Managed Agents (under the SDK's `beta` namespace) is persistent, reusable and versioned. Create it one time, save the ID that `agents.create` returns, and hand that ID to every later `sessions.create` call. In production, the create call belongs in your setup step and should be removed from the request path.

The handler then only starts sessions:

```typescript
const session = await client.beta.sessions.create({
  agent: storedAgentId,
  environment_id: storedEnvironmentId,
});
```

Here `storedAgentId` and `storedEnvironmentId` are the IDs you saved when you created the agent and the environment during setup.